**Reviewing a pull request that adds Claude thinking titles in Python. What should correct code look like, so I can compare?**

Compare it against this Anthropic Python SDK version:

```python
client = anthropic.Anthropic()

with client.beta.messages.stream(
    model="claude-opus-5-6",
    max_tokens=16000,
    betas=["thinking-display-titles-2026-12-01"],
    thinking={"type": "adaptive", "display": "titles"},
    messages=[{"role": "user", "content": "Plan a five-step rollout of a new search index."}],
) as stream:
    for event in stream:
        match event.type:
            case "thinking":
                print(event.thinking, end="", flush=True)
            case "text":
                print(event.text, end="", flush=True)
```

Look for four things. The call goes through the beta client's `stream` method, `betas` lists the titles beta, and `display` is `"titles"`. Finally, the loop branches on `event.type`: `"thinking"` events carry the titles (Claude Opus 5.6's short status lines) in `event.thinking`, and `"text"` events carry the answer in `event.text`.